`send_to_user` is the example name for a client-side tool that lets a long, asynchronous Claude Fable 5 agent deliver a message verbatim without ending its turn. Your application renders the input in its UI and returns a simple acknowledgement as the tool result.

```json
{
  "name": "send_to_user",
  "description": "Display a message directly to the user. Use this for progress updates, partial results, or content the user must see exactly as written before the task finishes.",
  "input_schema": {
    "type": "object",
    "properties": {
      "message": {
        "type": "string",
        "description": "The content to display to the user."
      }
    },
    "required": ["message"]
  }
}
```

Claude Fable 5 rarely calls the tool unless the system prompt instructs it to.